# Questions about private MCP servers and Claude Managed Agents

**Our MCP server has no public address. Why doesn't the MCP connector work with it?**

The MCP connector in Claude Managed Agents (beta) dials out from Anthropic's side. It works only with a server whose HTTP endpoint Anthropic can reach, whether directly or through an MCP tunnel.

**Can we avoid both a public endpoint and a tunnel?**

Yes, with a self-hosted sandbox. Let your worker be the MCP client and declare the server's tools on the agent as custom tools, which are tools your own code runs. The server then accepts no inbound connections from beyond your network.

**What happens when the agent uses one of those tools?**

It follows the ordinary custom tool path. An `agent.custom_tool_use` event comes from the agent. If the call is allowed, the worker in your sandbox relays it over its open MCP session to the server. The server's response goes back as a `user.custom_tool_result` posted by the worker.

**What do we install in Python, TypeScript, or Go?**

Add an MCP SDK beside the Anthropic SDK, whose client-side MCP helpers convert the server's tools into tools the worker can run. Use `pip install "anthropic[mcp]" "mcp>=1.24"` for Python, `npm install @modelcontextprotocol/sdk` for TypeScript, and `go get github.com/modelcontextprotocol/go-sdk` for Go.

**And in the other languages?**

Java projects depend on `com.anthropic:anthropic-java-mcp`. For C#, run `dotnet add package ModelContextProtocol`. PHP uses `composer require mcp/sdk`, and Ruby uses `bundle add mcp faraday event_stream_parser`. Rust needs `cargo add rmcp --features client,transport-streamable-http-client-reqwest`. None of these five SDKs includes `EnvironmentWorker`, the SDK worker that serves the tools. It is found only in Python, TypeScript, and Go.